# Design note: when AWS upstreams of the Claude apps gateway need model lists

Two settings in `gateway.yaml` are called `models`. One is a field inside a `mantle` upstream. The other is the optional top-level `models:` block, whose entries have an `id` and an `upstream_model` map of per-upstream model IDs.

**Amazon Bedrock Mantle endpoint (`mantle`, Claude Code v2.1.283 or later on every replica).** The upstream-level `models` field is required and works as a filter. It names the models that the AWS account has been granted on Mantle, spelled as clients send them, for example `claude-haiku-4-5`. A request for an unlisted model passes to the next upstream, so a `bedrock` upstream placed second can serve the remainder.

A Mantle model ID unknown to the gateway involves both settings. In this sketch, `my-mantle-model` and the bracketed ID are placeholders:

```yaml
upstreams:
  - name: mantle-east
    provider: mantle
    region: us-east-1
    models: [claude-haiku-4-5, my-mantle-model]
    auth: {}
  - provider: bedrock
    region: us-east-1
    auth: {}
models:
  - id: my-mantle-model
    upstream_model:
      mantle-east: <Mantle model ID>
```

The top-level entry maps the upstream's name to the ID, and the entry's `id` is repeated in the upstream's `models` field.

**Claude Platform on AWS (`anthropicAws`, v2.1.198 or later).** This platform is the first-party Anthropic API served on AWS infrastructure at `aws-external-anthropic.<region>.api.aws`. It takes first-party model IDs, honors `anthropic-beta` headers as sent and serves `count_tokens`, which removes the need for Bedrock-specific translation. Most built-in models therefore reach it with no `models:` block. Opus 5.6 and Sonnet 5.6 are offered only by adding the block, with the `anthropicAws` key of each entry's `upstream_model` map set to the first-party ID.